**What "Beta Service" means for Claude Platform OAuth**

Beta Service is the status of Claude Platform OAuth, and it means the software is prerelease. Endpoints, parameters and behavior can all change while the beta lasts, and the service might not be suitable for production use. Anthropic provides it under the Service Specific Terms together with the developer's agreement with Anthropic, of which the Commercial Terms of Service are one example.